**Which key can change a plugin marketplace's default**

Changing the default installation setting of an organization's plugin marketplace through the Claude API calls for an Admin API key, and that key needs the `write:plugins` scope. This is the accepted credential for `POST /v1/organizations/plugin_marketplaces/{marketplace_id}`, the method called Update Plugin Marketplace. The organization must also be a Claude Enterprise one, because the Plugins API is not open to organizations with HIPAA readiness enabled or to Claude Platform (Claude Console) organizations.